Four routes lead to raw recording permission for a Linux meeting bot on the Zoom Meeting SDK. Two depend on roles in the meeting: the bot holds host or co-host status, or the host grants it permission to record. The other two depend on tokens. One is a recording token fetched with the Zoom REST API operation `meetingLocalRecordingJoinToken` and used as `recording_token`. The other is an OBF token set as `app_privilege_token` at join time. This list comes from the Zoom plugin's `meeting-sdk/linux` skill.

```cpp
auto& params = join_param.param.withoutloginuserJoin;
params.app_privilege_token = obf_token.c_str();
```